# Reviewer's checklist: reading the labels on a `/clearance` memo

A triage memo from the `/clearance` skill (ip-legal plugin, Anthropic's claude-for-legal repository) is a first pass on a proposed trademark and not a clearance opinion. Two labels tell a reviewing attorney how limited a given run was.

**Look for `[PROVISIONAL]`.**

- The tag means the user said "provisional" instead of configuring the practice profile that tailors the plugin to their practice.
- It should appear on the reviewer note and on every finding block.
- Such a run assumed a lawyer role, a middle risk appetite and US jurisdiction, meaning USPTO plus common-law.
- No playbook was applied. Claude performed the full analysis instead of matching against a position list.
- The memo should close with a note that begins "That was a generic run against default assumptions" and points to `/ip-legal:cold-start-interview`, a setup of about 2 minutes that calibrates output to the user's own playbook, jurisdiction and risk appetite.

**Look for "No database search was run."**

- Claude must write this statement whenever no search connector was available.
- It confirms that the triage did not reach TESS, Solve Intelligence, Descrybe, CourtListener, state registries, Madrid/WIPO, or any common law or unregistered-mark sources.
- It warns that no conclusion about availability is possible until a knockout or full search across those databases has been done.
- Nothing inferred from model knowledge should be presented as a search finding; the skill prohibits that.
- What remains is intrinsic-bar analysis (problems in the mark itself) and structured confusion factors, measured only against marks that the user identified or that arose in the conversation.